# Glossary: labels on a research preview MCP tunnel's page

After a credential leak, an Owner opens the tunnel's page from **Organization settings > Tunnels** in claude.ai. For a research preview tunnel, the labels on that page point to different responses.

**Beta badge.** The badge sends you to the research preview responses, but it doesn't select among them. The banner or token on the page does that.

**"This is a beta tunnel" (banner).** With this banner, any leak leads to a permanent archive. An Owner revokes the Tunnels API keys, removes the connectors, and archives the tunnel, in that sequence. Your Anthropic account team is notified afterward.

**"Use connect tokens for this tunnel" or Beta token.** A page with either one follows a separate set of steps. A **Beta token** has no **Revoke** action, so an Owner rotates an exposed one, which disconnects the tunnel clients that use it, and contacts the account team.

**Tunnel token.** This label appears when the organization doesn't have access to MCP tunnels, and it takes the place of a banner or **Beta token**. What the page lets you do with the token picks the response:

| You can | Follow |
| --- | --- |
| Show its value | The steps for "This is a beta tunnel" |
| Only rotate it | The steps for a **Beta token** |

**Access to MCP tunnels.** An organization needs this access to set up a new tunnel. If you archived a tunnel whose page carried no banner, request the access in the same contact with your Anthropic account team.